Noor maintains automations for a university department and has two opposite worries about letting an assistant into her workspace. Approving every harmless lookup would be tedious, yet she doesn't want anything altered or removed before she has seen the request.

The Tines 3B connector for Claude treats the two cases differently. Read-only tools can run without per-call confirmation, meaning Noor need not approve each individual call that only reads information. Actions that change or delete data are flagged so that Claude asks the user first. In practice, when she has Claude inspect information in her 3B tenant, those read-only calls can proceed without a prompt each time. When her request involves changing or deleting data, Claude asks her before it acts.